An agent working with Confluence Cloud over REST needs the endpoints for many kinds of objects: pages and blog posts, spaces and their permissions, comments, attachments, labels, versions, content properties, users and groups. It also needs to know about body formats, content conversion, storage format macros and search with CQL. Anthropic gathers all of these in one endpoint reference, `references/api.md`, which ships in the confluence-api skill of the confluence plugin in the claude-tag-plugins repository on GitHub.